**What wakes the agent after it launches scripts in Managed Agents?**

*New to async tools in Claude Managed Agents (beta). Once the agent starts a script, does it keep talking, or pause until the script finishes?*

It pauses, though not necessarily until the script finishes. With async tools, the agent makes its tool calls from scripts. After a response that does nothing but start scripts, or one that uses no tool at all, the agent waits. Three things end the wait: output from a script, the end of a script, or an incoming message. A call that turns into an MCP Task can end it too.

Two situations skip the wait entirely. If the response that starts scripts is cut off, or if a script fails to start, the agent carries on right away.